**Q: Does everyone answer the same questions in the litigation-legal cold-start interview? I'm a firm associate and don't want to be quizzed on board memos.**

No, the interview branches, and you should not see those questions. The `/cold-start-interview` skill in anthropics/claude-for-legal routes by the role you pick.

The role `firm-associate` runs the Firm-associate path (Parts A–D), which covers case theory and seed briefs. It skips the in-house portfolio, outside-counsel and board-memo questions, as well as the solo caseload and economics questions. The role `in-house` runs the In-house path (Pillars 1–3), with reserves and board memos, and skips the firm-associate and solo sections. Someone who chooses `other` is asked for a one-sentence description, and the skill tells Claude to pick the closest branch from it.